Score-selected splits and oversized noise floors are both top-severity defects in an eval used to improve a Claude prompt or configuration. A score-selected split picks training cases by baseline score instead of at random, so low-scoring cases can "improve" on re-run by chance alone. An oversized noise floor, the half-width of the paired-difference 95% CI, is larger than the effect being sought. Each makes the numbers actively misleading. For the split, re-drawing it is a small change that fixes the finding.